Devon owns a bicycle repair shop that moved across town last spring. Customers keep mentioning that an AI assistant gave them the old address, and he wants to work out which statements in those answers are out of date in ways that matter.

SEO Toolkit & AI Visibility - Automations.app, a plugin listed in the Claude marketplace on claude.com, includes a skill for this called `ai-answer-fact-drift-review`. The listing says it identifies material outdated statements in observed AI-generated answers about a business.

The word "observed" matters, because the skill works from real answers. Its listed inputs are actual dated example answers, current primary facts and proof of change. For Devon, that means saving the AI answers he has seen along with their dates, writing down the shop's current details, and supplying evidence that the address changed.